**Update User Profile (Claude API)**

`POST /v1/user_profiles/{user_profile_id}` is the Claude API's Update User Profile endpoint. It changes the details of a user profile, which is the record of an entity that a platform serves through the API, such as one of its end-users. The update is partial: any field left out of the request body stays as it was. A request that carries only a new `name`, for instance, replaces the name and does not touch the stored access type, metadata or external user details.